**Review comments on a plan to export group membership**

A teammate proposes reconciling Claude Enterprise groups against an external system of record using the Compliance API. The plan has two calls:

```bash
curl --fail-with-body -sS -G \
  "https://api.anthropic.com/v1/compliance/groups" \
  -H "x-api-key: $ANTHROPIC_COMPLIANCE_ACCESS_KEY" \
  -H "anthropic-version: 2026-10-21"

curl --fail-with-body -sS -G \
  "https://api.anthropic.com/v1/compliance/groups/$GROUP_ID/members" \
  -H "x-api-key: $ANTHROPIC_COMPLIANCE_ACCESS_KEY" \
  -H "anthropic-version: 2026-10-21"
```

**1. The order is right.** The first call lists both role-based access control (RBAC) groups and groups provisioned through SCIM, the identity-sync standard. The second runs once for each group ID. When only one known group matters, Get Compliance Group retrieves it by ID.

**2. Paging is missing.** Both lists are paginated and accept the `limit` and `page` parameters used by the organization users endpoint. While `has_more` is `true`, send `next_page` back unchanged as `page`.

**3. The planned key is too narrow.** The plan creates a Compliance Access Key with `read:compliance_org_data` alone. That scope covers listing and retrieving groups, but the members call requires `read:compliance_user_data`. Create the key with both.

**4. The "full name" column needs a third call.** Member records provide `user_id`, `email`, `created_at` and `updated_at`. Full names come from the organization users list.

**5. Keep `user_id` in the export.** It is the `user_...` identifier accepted by the Activity Feed, the chat list and the remote session list. It also equals `user.id` on local session objects and on user-owned remote session objects. Agent-owned remote sessions are the exception: they hold a human's ID in `started_by_user.id`, and only when one is recorded.